**Study card: 14, 11, 10 and 7, counted by model family**

The browser and computer use SDK toolsets connect Claude to a browser or desktop from Python or TypeScript. The feature is in beta on select models, and each platform has its own selection. Counting models per family makes the four distinct lists easier to remember.

| Platform | Opus | Sonnet | Haiku | Fable | Mythos | Total |
| --- | --- | --- | --- | --- | --- | --- |
| Claude API, Claude Models on Google Cloud (Anthropic managed and Google managed), Microsoft Foundry (hosted on Anthropic) | 4 | 3 | 1 | 3 | 3 | 14 |
| Claude Platform on AWS | 4 | 3 | 1 | 3 | 0 | 11 |
| Amazon Bedrock | 3 | 2 | 1 | 2 | 2 | 10 |
| Microsoft Foundry (hosted on Azure) | 3 | 3 | 1 | 0 | 0 | 7 |

The top row is the broadest. Its four Opus models are Claude Opus 5.6, 5.5, 5 and 4.8. The Sonnet models are Claude Sonnet 5.6, 5.5 and 5, the Fable models are Claude Fable 5.2, 5.1 and 5, and the Mythos models are Claude Mythos 5.2, 5.1 and 5. Claude Haiku 5.5 completes the 14.

Claude Platform on AWS has that list with all three Mythos models removed, which leaves 11.

Amazon Bedrock keeps all five families but lacks the highest version in four of them. Its ten are Claude Opus 5.5, 5 and 4.8, Claude Sonnet 5.5 and 5, Claude Fable 5.1 and 5, Claude Mythos 5.1 and 5, and Claude Haiku 5.5.

The Haiku column reads 1 in each row because Claude Haiku 5.5 is supported on every platform and no other Haiku model is supported on any. All rows describe beta support through the Messages API.